When a regulated function raises a question during a Claude Enterprise rollout, evidence can answer it only if the record already exists. Pluto, Claude Academy's example company, therefore switches recording on before any members arrive, so Payments & Trust receives evidence and has no need to escalate. The Compliance API supplies the security review Pluto already runs, telemetry flows to the observability stack, and adoption is tracked for each group separately. This setup belongs to Pluto's Visibility decision.